# Worked example: where content starts on a slide

This example follows the `ppt-template-creator` skill, which belongs to the financial-analysis plugin of Anthropic's anthropics/financial-services repository and converts PowerPoint templates into reusable skills.

**Problem.** A template's subtitle ends at y=1.38". Can a table begin right there?

**Caution.** The skill warns that the content area does not always start immediately after the subtitle placeholder. Many templates keep a visual border, a line or reserved space between the subtitle and the content.

**Method.** Look at Layout 2, or a similar content layout, for an OBJECT placeholder. In the skill's python-pptx numbering OBJECT is type 7, while TITLE is 1 and BODY is 2. With the template loaded as `prs`, this loop prints each OBJECT's top edge, divided by 914400 to express it in inches, the same conversion the skill uses for slide dimensions and all placeholder positions:

```python
for idx, layout in enumerate(prs.slide_layouts):
    for ph in layout.placeholders:
        try:
            if ph.placeholder_format.type == 7:  # OBJECT type
                top = ph.top / 914400
                print(f"Layout [{idx}] {layout.name}: OBJECT starts at y={top:.2f}\"")
        except:
            pass
```

**Result.** In the skill's example the OBJECT placeholder starts at y=1.90". The 0.52" gap below the subtitle is reserved for a border or line and stays empty, so the table begins at 1.90".

**Recording it.** The generated skill has a Content Area Boundaries section that lists the left margin, the top (below the subtitle placeholder), the width, and a height that ends before the footer. For 4-quadrant layouts it adds x and width for the left and right columns, and y and height for the top and bottom rows. Custom textboxes, tables and charts must stay inside these boundaries so that they do not overlap titles, footers or source lines.